**Which credential serves which service in Claude Code Action**

Access to the Claude API and access to GitHub rely on different credentials in Claude Code Action. For the Claude API, the relevant inputs are `anthropic_api_key` and `claude_code_oauth_token`, and neither is meant for GitHub. For GitHub, the action defaults to a GitHub App OIDC token, but a token supplied by the user ranks above that default. The user supplies it through the `github_token` input, and the code that sets up the token in the anthropics/claude-code-action repository is `src/github/token.ts`.